# How to make an instruction apply in every Claude chat, and test that it does

This procedure follows the lesson "Give Claude persistent context" in Claude Academy's course "AI Fluency for Scientists (beta)". It compares an instruction typed into one chat with a standing instruction, which is an instruction saved in Claude's Settings.

1. **Type the instruction into a chat.** Send:

   ```
   From now on, any answer you give me should be in the form of a table.
   ```

   Ask a question in that chat. You should get a table.

2. **Open a clean test chat.** Start a new chat and, before sending the first message, turn memory off for this chat only, if it is on. The Help Center explains how. The chat should be empty, with none of your earlier messages.

3. **Repeat the question.** The answer is likely not a table, because an instruction typed in one chat likely does not carry over to a new chat with memory off.

4. **Save the instruction in Settings.** Add the table rule there as a standing instruction. If you get confused, ask Claude for help.

5. **Test again.** Start another new chat, switch memory off for it before the first message if it is on, and ask the same question. This time you should get a table, even with memory off.

6. **Clean up in two places.** Return to Settings and delete the standing instruction. The original chat still holds the instruction you typed, so undo it there separately:

   ```
   You can stop answering in tables now. Answer in whatever form suits the question.
   ```